Both the warehouse-robot status server and the sign-in server of a toy distributor live on the internal network. A developer connecting the status tools to claude.ai figures that sign-in can't work from outside, and that it isn't needed, since only the company's own organization is served.

Half of that holds. An MCP tunnel in Claude Enterprise, which adds a private Model Context Protocol (MCP) server to claude.ai as a custom connector, does serve only the organization that created it. The tunnel doesn't authenticate callers, though. Each MCP server behind it should require OAuth authentication, the status server included.

A private authorization server is no obstacle. When it is internal too, OAuth sign-in can be set up through the tunnel, so the distributor keeps its sign-in server private and still requires authentication on the status server.